"So these chats never got screened?" asks a support lead at a bike-share company, looking at a query that returned no rows. The developer had pulled the records of Anthropic staff viewing the rider-help bot's Claude API traffic.

Those records come from Access Transparency, which writes an `anthropic_access` event to the Compliance API Activity Feed when an Anthropic employee views covered prompt or response content. The events log human access only. An empty feed supports one conclusion: no human at Anthropic has viewed the covered content. It does not mean the chats escaped automated handling, because Anthropic's safety systems and classifiers keep processing content as part of normal operation and generate no `anthropic_access` events.

The developer should also allow for delay. Events are delivered within 2 business days of the access, so the most recent days may still be incomplete.